**While going through the EFS maintenance role I spotted `s3:ListBucketMultipartUploads`. What uses that, and what else can the role do?**

Anthropic did not make that call when the Terraform file was written. It is granted so that a later use needs no update to your setup.

The rest of `anthropic-maintenance`, the `maintenance` role's policy for an Enterprise Frontier Safeguards (EFS) customer-held S3 bucket on Claude Platform, allows:

- Reading, writing and soft-deleting under `slab/`, `media/`, `slab-manifest/` and their `safeguards-data/` counterparts.
- Reading inventory reports and the bucket's configuration.
- `kms:GenerateDataKey` and `kms:Decrypt` on the bucket's key, only through S3.

The soft delete is `s3:DeleteObject`. The policy never grants `s3:DeleteObjectVersion`, so this role cannot permanently remove an object version.